A chess-coaching app is moving its move-explanation backend from `api.anthropic.com` to Claude Platform on AWS. The engineer handling the move has one line left on his checklist: does data get kept differently afterward, and who can arrange for prompts not to be stored?

The retention policy stays the same, because Claude Platform on AWS follows the first-party Claude API's policy and Anthropic remains the data processor.

The arrangement he is describing is zero data retention (Legacy ZDR). It prevents prompts and responses from being stored at rest after the API response is returned, except where needed to comply with law or combat misuse. On Claude Platform on AWS it is available on request, and he gets it enabled by contacting the company's Anthropic account representative. Even with ZDR, Anthropic may retain inputs and outputs for up to 2 years if its automated trust and safety systems flag a chat or session.